EFS, short for Enterprise Frontier Safeguards, is offered by Anthropic as a beta. Its availability rests on the agreement that an organization has with Anthropic. Examples of such agreements are the Internal use only terms, the Commercial Terms of Service (https://www.anthropic.com/legal/commercial-terms), and the Service Specific Terms (https://www.anthropic.com/legal/service-specific-terms). Customer-owned storage, in which a workspace uses the customer's own Amazon S3 or Google Cloud Storage bucket, is used with EFS.